An audiobook studio's developer splits manuscript preparation between two AI agents: one cleans up chapter files, and another builds a pronunciation list from them. Each runs in a separate session, so a script shuttles files from one to the other after every step.

A multiagent session in Claude Managed Agents (beta) removes the shuttling. One session can hold several agents: a coordinator agent, which hands out tasks, and the subagents that receive them. All of these agents share one container and one filesystem, so a cleaned chapter that one subagent writes to disk is there for the next agent to open.

The sharing covers the container and its files. Conversations stay apart: each agent runs in its own thread, a context-isolated event stream with its own history. The developer enables delegation by adding a `multiagent` block to the coordinator when calling `client.beta.agents.create` in the Python SDK.